**We generate tool descriptions from docstrings at request time. Could a deploy that rewords one docstring hurt running conversations?**

Yes, if those conversations replay thinking blocks to a model that runs the preserved-thinking prefix check, such as Claude Fable 5.1. The prefix check is how the Claude API confirms that the conversation before a replayed `thinking` block is unchanged, and it compares each tool as a full definition: name, description and `input_schema` together.

A reworded description on a single tool therefore invalidates every thinking block minted before the change, even when the name and schema are identical. The API reports it as `prefix_binding_mismatch` with `pattern=tool_schema_changed`. Capture each tool's text when a conversation starts, and send that same text for the life of the conversation.